The `reconciliation` skill belongs to the finance plugin in Anthropic's GitHub repository anthropics/knowledge-work-plugins, at `finance/skills/reconciliation/SKILL.md`. It reconciles accounts by comparing general ledger (GL) balances to subledgers, bank statements or third-party data. Its argument hint asks for an account and a period:

```
argument-hint: "<account> [period]"
```

The skill carries a warning at the top: it assists with reconciliation workflows but does not provide financial advice, and all reconciliations should be reviewed by qualified financial professionals before sign-off.